Suppose a Google Cloud project used for Claude Models on Google Cloud (Google managed), or an AWS account used for Amazon Bedrock, was linked to the wrong Anthropic organization for user profiles, the per-end-customer records whose IDs accompany Claude requests. You can't unlink it yourself, and the Verification Portal turns down a new link while one to another organization exists. The way to get it moved is to ask your Anthropic account team.